**Why a client rebuilds its to-do list from history**

How does a client learn what it still has to answer once its connection comes back? In Claude Managed Agents (beta), with async tools, the answer comes from the full history: list the threads, and read every thread's events from the first one. The standard reconnect-without-missing-events steps still apply, but the calls in the history can't be skipped. A thread in the `running` state may have a call waiting on the client, so the latest idle event might not mention that call.